With per-message effort, a conversation on Claude Fable 5.1 does not have to keep one effort level from start to finish. Effort steers how much the model thinks, and on the Claude API it defaults to `high` for Claude Fable 5.1. The feature lets a developer switch to another level midway through the conversation, and making that switch leaves the prompt cache valid.